Each customer of a mobile app's pay-as-you-go coding helper sees a small cost estimate under every answer. The estimate assumes that one price list covers the whole call, even when a different model ended up replying.

With server-side fallback, the beta Messages API feature that reruns a refused request on another model (beta `server-side-fallback-2026-07-01`), billing works per attempt: each attempt is charged at the prices of the model that ran it. The response lists the attempts in `usage.iterations`, shortened here, with `FALLBACK_MODEL_ID` standing for the fallback model's ID:

```json
"iterations": [
  { "type": "message", "model": "claude-opus-5-5",
    "input_tokens": 535, "output_tokens": 0 },
  { "type": "fallback_message", "model": "FALLBACK_MODEL_ID",
    "input_tokens": 412, "output_tokens": 264 }
]
```

The estimate should go entry by entry and apply the prices of each entry's `model`, rather than pricing everything as Claude Opus 5.5. A `fallback_message` entry is the sign that a fallback model ran.